Showing the state of an iMessage channel in Claude Code takes only two abilities: reading a file and listing a path. Those are the two allowed tools, `Read` and `Bash(ls *)`, of the iMessage plugin's status skill. A user can call that skill themselves, since it is declared `user-invocable: true`, but adding arguments changes nothing because `$ARGUMENTS` is unused. The skill in question is `/imessage:configure`.